# Questions and answers: Claude Code plugins across cloud, desktop, Cowork, and terminal sessions

**My repository lists a marketplace under `extraKnownMarketplaces`. Why doesn't my cloud session have it?**
`extraKnownMarketplaces` declares marketplaces that should exist, but a repository's entries are added only through the workspace trust dialog. An Anthropic-hosted cloud session never displays that dialog, so the marketplaces aren't added.

**Do plugins from my claude.ai account reach a cloud session?**
Yes. Plugins that you or your organization turn on for your claude.ai account load in cloud sessions, in Cowork sessions, and in terminal sessions where you sign in with that account. Their ids end in `@synced`, and they come without a marketplace or an install record.

**When are synced plugins downloaded in cloud sessions and Cowork?**
A cloud session gets them when you start it or when Claude starts a thread in your project. In Cowork, Claude Code downloads them at session start into the environment that belongs to that session.

**How often does my terminal pick up changes?**
It syncs once per launch. Starting with v2.1.273, Claude Code syncs in the background each time it starts, downloading new and updated plugins and dropping any that you or your organization turned off. A plugin you toggle on claude.ai during a terminal session is downloaded or removed at the next start.

**I edited a repository plugin in a worktree session opened from the desktop app. Why do I see the old behavior?**
Claude Code may be reading the plugin from the main checkout's `.claude/skills/` and not from the worktree's copy. Check which of the two folders contains your edits.